Ingrid maintains the firewall at a construction firm. Since Claude Desktop there sends its model requests to the firm's own inference provider, she allowed that provider and the hosts on the Claude Desktop firewall rules list, and nothing more. Site managers now report the message "Can’t reach api.anthropic.com".

The firm manages Claude Desktop 3P with the Enterprise Admin Console, whose configuration Anthropic hosts, and that deployment needs more hosts than the firewall rules list covers. Devices must reach `api.anthropic.com` at every launch and while the app runs, so a one-time opening during setup won't do. Usage analytics reports go to this host too. Prompts, responses, and files still go to the firm's provider. Once Ingrid restores access, the app retries in the background, or immediately if the user quits and reopens it.